An alert rule at an animation studio pages the platform team with "quota exhausted" on every 429. Last night it fired while a tool was reading the conversation from one huge session run on an artist's workstation, and the team nearly asked for a bigger allowance.

That response was not about quota. In the Claude Compliance API, local sessions are those that run on users' machines, and their messages are read with `GET /v1/compliance/apps/sessions/local/{session_id}/messages`. On a very large session, this endpoint might return the 429 known as "Server busy reading large transcripts". Its status code matches the rate-limit responses, but it is neither a rate limit nor a limit on the organization, and it comes from no request budget. Only the local session messages endpoint returns it. The alert rule should stop treating every 429 from that endpoint as proof that the organization sent too many requests.